**I'd like to kick off a Claude Code goal from a shell script and have it run to the end without me sitting there. What's the command, and how do I abort it?**

Pass the `/goal` command and its completion condition to `claude` with the `-p` flag, which selects non-interactive mode. The goal's whole loop then runs in a single invocation:

```bash
claude -p "/goal CHANGELOG.md has an entry for every PR merged this week" --permission-mode auto
```

The `--permission-mode auto` part turns on auto mode so Claude can edit files. It is there because a goal does not change the permission mode by itself. To stop a non-interactive goal before it resolves, interrupt the process with Ctrl+C.